**In the Python SDK, where do I find 5-minute versus 1-hour cache writes so I can bill them separately?**

Both live under `usage.cache_creation`, as `ephemeral_5m_input_tokens` and `ephemeral_1h_input_tokens`. Treat them as 0 when `cache_creation` is missing, and fall back to 0 for cache reads too. This function takes a Claude API response and prices per million tokens:

```python
def request_cost(response, input_price, cache_read_price, output_price):
    usage = response.usage
    cache_writes = usage.cache_creation
    writes_1h = cache_writes.ephemeral_1h_input_tokens if cache_writes else 0
    writes_5m = cache_writes.ephemeral_5m_input_tokens if cache_writes else 0
    return (
        usage.input_tokens * input_price
        + writes_1h * input_price * 2.0
        + writes_5m * input_price * 1.25
        + (usage.cache_read_input_tokens or 0) * cache_read_price
        + usage.output_tokens * output_price
    ) / 1_000_000
```

For Claude Opus 5.5 list prices, call `request_cost(response, 4.00, 0.20, 20.00)`. Change all three prices for another model, since the cache-read multiplier differs by model.